Marta wrote a Claude Code plugin on her Windows desktop, where its deploy command loads without trouble. Her coworkers on macOS and Linux install the same plugin, get a `path escapes plugin directory` error, and find the command missing. The file is inside the plugin folder, so the message puzzles her.

The separator is the problem. She declared the component as `.\commands\deploy.md`. On macOS and Linux, Claude Code rejects a component path that contains a backslash anywhere in it, even when the path stays inside the plugin. Components declared with backslash paths therefore load on Windows only, and elsewhere the plugin loads without them.

The fix is to write every component path with forward slashes, in `plugin.json` and in marketplace entries:

```text
./commands/deploy.md
```